**`COMPACTION_THRESHOLD` in the Claude Cookbook chat example**

`COMPACTION_THRESHOLD` is a Python constant in the Claude Cookbook's manual chat compaction example (November 2025). It sets the token total above which the loop asks Claude for a summary and replaces the message history with it. The value, 3000 tokens, is deliberately low for demonstration, and real applications should choose a larger number.

```python
COMPACTION_THRESHOLD = 3000  # Compact when tokens exceed this (low for demo purposes)
```